An IT lead is deciding whether the overnight production report has to wait until the maintenance system gets a live connection. For now, that system only produces an export file.

According to the `daily-production-report` skill in Anthropic's Claude for Manufacturing plugin, the overnight run is "unaffected in any meaningful way" by a missing CMMS (maintenance system) connector. That run is Chain 3, Morning plant pulse, in which this skill follows `data-consolidate`. The skill's reason is that Chain 3 is an overnight batch, so export cadence is already the right cadence.

One safeguard applies. The freshness banner, which sits directly under any safety blocks and shows how old the sources are, names maintenance as export-sourced so nobody assumes it is live. The IT lead can proceed on exports, with readers told where the maintenance data came from.